**Q: What is Omitly in the Claude marketplace?**

Omitly is a plugin listed in the Claude marketplace at claude.com/marketplace/plugins/omitly. Its listing describes it as "Free on-device PDF tools for Claude", meaning tools that do their work on the user's own computer.

According to the listing, Omitly does three kinds of jobs. It finds sensitive content in a PDF. It checks whether a redacted PDF still exposes sensitive text. It also handles page operations: merging, splitting, extracting and editing pages. The listing has an "Add to Claude" link for adding the plugin.